**Before I commit to it: what can the `ant` command-line worker do for self-hosted Claude Managed Agents, and where does it stop?**

The `ant` CLI worker (Managed Agents is in beta) covers three capabilities:

- **Always-on polling**, where a long-running process polls the queue continuously.
- **Sandbox per session**, where each claimed session gets a fresh sandbox.
- **Memory stores**, using the default sync settings.

Two things are missing. It doesn't support custom tools, and it can't be webhook-triggered, meaning woken by the `session.status_run_started` event to begin polling. For either of those, or for memory store sync that you can configure, use an SDK worker in Python, TypeScript, or Go.